Getting the latest version of a document to each person who attaches it in Claude Code takes one design choice on the MCP server: read the data from the place where it is maintained. If event planners edit an agenda in the company booking system, later attachments reflect their edits. This works because the MCP server runs the resource function anew each time someone attaches that resource.